Deciding whether to visualize the progress of a Claude app through rounds of eval-scored changes is left to whoever builds the page, since a graph can be omitted. The contents of a graph are restricted, though: what was tried in each round, in order, and nothing else. That is the chart rule for an extra hillclimb results page, a static HTML page made in addition to `report.html`.